**Can I save my agent with its MCP server URL now and have our admin approve the host later? We're on self-hosted Claude Managed Agents.**

It has to happen the other way around. The host of the Model Context Protocol (MCP) server must be on the allowlist, with the change applied, before the agent is saved. Ask your admin to add the exact hostname to `mcp.allowed_hostnames` in the settings file and apply it. Once that's done, add the server's URL to the agent with the MCP connector. Saving too early returns a `400` error.

Check the URL's scheme as well. It must use HTTPS, and the only exception is a host that is a loopback address.